Mei-Ling freelances as a Python developer and can already run one test question against Claude and get a score back. Her file now holds many questions, and she has been calling her function once per question in separate notebook cells.

She needs `run_eval`, the main orchestrator of the evaluation pipeline in the Claude Academy course "Claude with Amazon Bedrock". It takes the dataset of test cases, loops through every one, and gathers the results into a single list:

```python
def run_eval(dataset):
    results = []
    for test_case in dataset:
        result = run_test_case(test_case)
        results.append(result)
    return results
```

For each case it calls `run_test_case`, the pipeline function that gets Claude's output for one test case, grades it, and returns a dictionary with `output`, `test_case` and `score`. One call to `run_eval` replaces all of Mei-Ling's cells, and the returned list holds one dictionary per test case.